A QA tester plans to have Claude Code click through a locally served web app inside an isolated VM, with approvals switched off for the run. She expects that browser actions will still stop for confirmation, since they feel different from editing files.

She can't count on that. In `bypassPermissions` mode, which disables most permission prompts and safety checks, Claude in Chrome actions can skip safety checks and permission prompts. Actions in the Desktop Browser pane can skip them too, on Claude Code v2.1.345 or later. Clicks and other browser actions may therefore go ahead unreviewed.

The usual warning covers her browser work as well: use `bypassPermissions` only in isolated environments like containers, VMs, or dev containers without internet access. If she wants background safety checks with far fewer prompts, auto mode is the alternative.